**A folder ending in `.app` or a `resources` folder in a workflow on a Mac**

Two details are worth checking when a workflow in Claude Science (beta) hits `Operation not permitted` under remote control or **Run directly on this Mac**, whose sandbox protects the Mac by blocking some Mac app file names. One is the project folder's name: pick a folder that doesn't end in `.app`. The other is whether the workflow has a `resources` folder, in which case `shadow: "shallow"` should become `shadow: "full"`. Both fixes are for Snakemake.